Yesterday Gareth let a Claude Code cloud session run a build on his own laptop, then disconnected the computer. Today he wants to send the session to a teammate and can't, and opening it in a browser on another machine asks him to sign in again.

Both effects come from connecting a computer to the session. A cloud session that has been connected can't be shared, and it opens only on trusted devices, so a browser or Desktop app that isn't trusted yet can ask for a fresh sign-in. Disconnecting doesn't lift either limit; both stay on that session.

Gareth can sign in again to open the session on the other machine. For future work that he plans to share with teammates, he should use a session in which he doesn't select **Allow** when Claude asks to use a folder on his computer.